Knowing which Model Context Protocol (MCP) servers are connected to Claude Enterprise does not require reading anyone's prompts or conversations. One read-only scope, which stays away from that content entirely, is enough to follow servers as they are added, removed, or active. Salt Security built its Claude Compliance API integration this way, providing security teams an inventory that is continuous and authoritative.